**Q: Our helpdesk spends ages trying to recreate Zoom problems that users describe in a sentence or two. Is there a pattern for handing the support team something more concrete?**

The "Support/Triage Diagnostic Capture" scenario addresses this. It appears in the probe-sdk skill of the partner-built Zoom plugin for Claude, in Anthropic's knowledge-work-plugins repository. The approach is to collect the final diagnostic report from the Zoom Probe SDK for your helpdesk workflow and attach it to the support ticket, which is meant to reduce the time spent reproducing the issue. The skill also says to compare each report against a known-good baseline by browser/OS cohort, so a report is judged against healthy results from the same browser and operating system group.